After a cleanup commit removed an old header, a photo archive's admin page stopped loading beyond its first batch of stored images. The loop that asks for "everything after the last ID" now gets a 400 error.

The Files API on Claude Platform paginates differently depending on the `files-api-2025-04-14` beta header. With it, a list response is `{ data, has_more, first_id, last_id }`, and the cursors are `before_id` and `after_id`. Without it, the response is `{ data, next_page }`, and the two old cursors return a 400 error.

The developer fixes the loop by passing `next_page` back as the `page` query parameter on `GET /v1/files`, or by using the SDK's auto-pagination helpers. When he only needs to check a known set of images, he can pass up to 100 file IDs as `ids[]` parameters.